**Console wizard versus Admin API: different settings?**

*I clicked through the Claude Console to connect one AWS workload as a trial. For the rest I'd like to use the Admin API. Do I need to work out a new set of values?*

The values are the same whether you type them into the Console wizard or send them to the Admin API. Either way, the Anthropic side of AWS Workload Identity Federation is three resources: a federation issuer (your account's STS issuer URL), a service account (the target the workload maps to), and a federation rule (which matches the token's role ARN and audience). One prerequisite to check: whoever sets this up needs permission to create service accounts, federation issuers, and federation rules in the Claude Console for your Anthropic organization.